**Q: Could someone give me the pass/fail logic for walking Claude model tiers and effort levels to cut cost? Just the core moves.**

There are two. A cell is one model tier at one effort level, and it passes if it clears your pre-registered eval quality floor.

- **Pass:** record the cell as the incumbent (the best answer so far), call its cost c*, and step down one model tier.
- **Fail:** stay on the same tier and step right, to higher effort.

One constraint applies to both moves as soon as an incumbent exists: enter only cells projected to cost less than c*. Before the first pass there is no c*, so the top tier's rightward steps have no cost bound. Results inside the eval's noise bar of the floor get re-run before you act on them.